**Is this a bug worth filing? A file-scanning worker finishes its job and never emits one delta.**

*Claude Managed Agents, multiagent session, beta. I triple-checked the thread ID and the `event_deltas[]` value. The worker's prompt says to scan the files and report back.*

Hold off on the bug report, because the prompt explains it. Previews, the partial text streamed during generation, cover plain assistant text only. When a subagent answers its coordinator, that reply travels as an `agent.thread_message_sent` event, and that event is never previewed. A worker whose only output is the report has nothing previewable to send, so a correct opt-in on the correct thread stream still yields no deltas. If you need live text, have the worker write a plain assistant message in its own thread before it reports.